Human support staff who enhance AI systems while concentrating on the most complex customer needs were described in a Claude customer case study as "strategic operators." The phrase referred to an expected future role for customer support teams rather than to a measured result. It appeared in the case study's discussion of human-AI collaboration in customer support. The company holding this outlook was Intercom, the customer service software maker behind Fin, a support AI agent powered by Claude.